A technical writer, Amara, has been asked to fill in the line that tells Claude when to call her team's documentation helper in a Claude Code plugin. Her draft says only what the helper does, and she wants to know what else it needs.

That line is the agent's `description` field. According to the agent-development skill in Anthropic's plugin-dev toolkit (repository anthropics/claude-plugins-official), it must include three things: the triggering conditions, a short prose summary of the typical trigger scenarios, and a pointer to a "When to invoke" section in the agent body, where the detailed worked scenarios live. The skill gives this format:

```
Use this agent when [conditions]. Typical triggers include [scenario 1 in prose], [scenario 2 in prose], and [scenario 3 in prose]. See "When to invoke" in the agent body for worked scenarios.
```

Amara replaces each bracketed placeholder with her own conditions and scenarios.